Every time a shopper on a bicycle-parts store opens the "help me pick a drivetrain" widget, the backend starts a new run of a Claude agent. When the shopper presses "Start over", the developer currently just drops the stored identifier and wants the old run removed as well.

Each of those runs is a Claude Managed Agents session, and the Anthropic Go SDK removes one with `client.Beta.Sessions.Delete`, part of the beta namespace. The call needs a context, the session's ID and an empty `anthropic.BetaSessionDeleteParams{}`.

```go
_, err = client.Beta.Sessions.Delete(ctx, session.ID, anthropic.BetaSessionDeleteParams{})
if err != nil {
    panic(err)
}
```

The handler for "Start over" should make this call before it discards the ID, and it should inspect the returned error instead of assuming the deletion worked.